The preserved-thinking conversation check in the Claude API, which ties each replayed thinking block to the history before it on models such as Claude Fable 5.1 and Sonnet 5.5+, tolerates three text-format differences. It ignores whether content is a plain string or a single text block, it ignores leading and trailing whitespace of a text block, and it ignores text blocks containing only whitespace. Interior whitespace is treated differently: changing the spacing inside a text block that was already sent counts as an edit.